**We run Claude on AWS today and might move some workloads to Google Cloud or Microsoft Foundry. Will strict tool calls still be available after the move?**

Yes. Strict tool use, the `strict: true` setting that makes Claude's tool inputs conform to a tool's JSON Schema, is available through the Messages API on all of these platforms:

- Claude API
- Amazon Bedrock
- Amazon Bedrock (bedrock-runtime)
- Claude Platform on AWS
- Claude Models on Google Cloud (Anthropic managed)
- Claude Models on Google Cloud (Google managed)
- Microsoft Foundry

The feature's status is stable on each one. For your move, that covers all three AWS options, both Google Cloud variants regardless of who manages them, and Microsoft Foundry.